# Decision guide: supervising sandbox commands in Chat on Claude Desktop 3P

Advanced file analysis lets Claude run code in a local sandbox during a Chat conversation in Claude Desktop on third-party (3P). From version 2.42304.0, those commands can reach the hosts in `allowedEgressHosts`. An admin has three positions to choose from.

| Goal | Setting | Effect outside Chat |
| - | - | - |
| Commands run freely | Leave the default | None from this choice |
| Claude asks before each command | `"Bash"` set to `"ask"` in `builtinToolPolicy` | Tasks and Code sessions get the same policy |
| No sandbox commands, web fetch kept | `"Bash"` added to `disabledBuiltinTools` | No shell commands in tasks or Code sessions |

**The default** shows no approval prompt. A command can upload anything readable in the sandbox to a listed host and can run code downloaded from one, so the contents of the list define the exposure.

**The `"ask"` policy** fits when users need code execution on their files and the admin wants a prompt for each command. Users of tasks and Code sessions are subject to it too.

**Disabling `"Bash"`** fits when Chat should fetch web pages and never run commands. Claude also loses the ability to run commands with its shell tool in Code sessions and in tasks, including the tasks that users start from the home screen.

The choice carries the most weight when `allowedEgressHosts` contains `"*"`. That entry turns off network filtering in the sandbox, which leaves commands free to reach any host.